Two contractors compare notes. Mei pays for Claude Code with an API key and can't hand her terminal session over to the Claude Desktop app. Diego's client runs Claude Code on a third-party provider, and he can't do it either.

Both are trying to use `/desktop`, the Claude Code command that opens terminal work in Claude Desktop, but their causes differ. For a Claude Console account or an API key, the command requires Claude Code v2.1.347 or later, or v2.1.339 or later with feature-flag fetching on. With these sign-ins it also isn't available through an LLM gateway. Mei should check her version, update if needed, and confirm that no LLM gateway is in use.

An update won't help Diego. The `/desktop` command isn't available on a third-party provider at all, and the same is true in a Claude apps gateway session.